Finance has told the makers of a grant-proposal writing service to trim model spending by a fifth. They currently run on Claude Fable 5.1, using 30 million input and 6 million output tokens a month, and are thinking of shortening prompts to get there.

Claude Fable 5.2, the current Fable model, reaches the target through price alone. It costs $8 per million input tokens and $40 per million output tokens, against $10 and $50 for the legacy Claude Fable 5.1. At base rates the monthly bill for that token volume drops from $600 to $480.

The headline specifications match: both models have a 1M-token context window, 128K maximum output, a June 2026 knowledge cutoff, and always-on adaptive thinking, in which the model decides how much to think, with `effort` defaulting to `high`. Anthropic's migration guide lists what does change.